**Claude is connected to our issue tracker, but it files tickets in random projects with no labels. Can a skill help, or are skills only for documents?**

Skills aren't limited to documents. A custom skill for Claude (a folder with a `SKILL.md` file of instructions, loaded when a task matches its description) can also teach Claude how your team uses a tool you have connected. For an issue tracker, the skill can say which project new issues belong in, which labels to apply, and which template to fill out. Keep the division of labor in mind: the skill supplies your team's conventions, while the access to the tracker itself comes from the connection you set up, because a skill can't reach an outside service on its own.